# Worked example: setting up a colleague's unmanaged laptop for Claude Desktop on 3P

Priya administers Claude Desktop with third-party inference for a small team. Tomás joins with a laptop that is not enrolled in MDM.

**Building the configuration.** Priya opens the in-app configuration window on her own machine. Its sidebar groups settings just as the configuration reference does, so she fills in **Connection** first and then works down through the sections the team needs.

**Choosing how to transfer it.** She considers copying her `configLibrary/` directory to his laptop and rejects the idea. Her app can use her device's secure storage, so the API key in those files is encrypted for her OS user account. On Tomás's laptop, Claude Desktop would show **Claude can’t read your saved key** and refuse to start sessions until he entered the key and restarted the app. A disk image, profile template, or setup script that carries those files has the same problem.

She exports **JSON config** instead. Because the file contains the API key in plain text, she sends it with the care she gives the key itself.

**Importing.** In the configuration window on his laptop, Tomás opens the configuration picker at the top right, picks **Import configuration…**, selects the file, clicks **Apply Changes**, and finishes with **Relaunch now**.

**Hiding the Developer menu.** Tomás wants Developer mode off afterward. He goes to **Developer → Open Developer Config File**, changes `"allowDevTools": true` to `false` (deleting the file also works), and saves. After he quits and reopens Claude Desktop, the **Developer** menu is gone.